Halfway through a long automated review of her game server's code, an engineer notices a typo in a config file and is tempted to fix it on the spot. She is running the attack surface analysis of the Claude Security plugin for Claude Code, and the fix should wait. The checkout should stay as it is while the analysis runs, because a change normally stops the analysis after the stage that is running and makes the report read `unverified`.

Two other conditions apply to the same run. The analysis should be run in auto mode, and Claude Code should be left open until the analysis has finished, which can take one to two and a half hours. Once it has finished, she can correct the typo.